**Q: I assumed that adopting MCP means writing both a client and a server. That's what the "Building with the Claude API" course does, so isn't it required?**

No. In most real-world projects that use the Model Context Protocol (MCP), a developer implements either an MCP client or an MCP server, not both. The client is the piece that lets an application communicate with a server and access its functionality, and the server is the piece that provides that functionality, such as tools. The Claude Academy course "Building with the Claude API" builds both in a single project only so that learners can see how the two work together. Treat that pairing as a teaching choice, and expect your own project to cover one side in most cases.